To look up one particular version of a Plugin in a Claude Enterprise organization, or to fetch whichever version is newest, send a `GET` request to `/v1/organizations/plugins/{plugin_id}/versions/{version}`. One call returns one version, chosen by its version ID or by the word `latest`. This operation is called Get Plugin Version and belongs to the Plugins API, which is unavailable to Claude Console organizations and to those that have HIPAA readiness enabled.